**Q: If I feed Seedance the audio from my first clip as a reference in QuickDesign, won't the speaker just repeat those same lines?**

No. According to the QuickDesign skill's voice-continuity reference, the `audio_urls` parameter of Seedance 2.0 R2V (reference-to-video), set in the CLI with `--reference-audio`, locks the voice character across segments: timbre, pacing and accent feel. It does not dictate what is said. The words come from each segment's prompt, where you write them as quoted speech, in the form `The person says: "..."`. Segment 2 can therefore use segment 1's audio as its reference and speak entirely different lines in a matching voice.